The "Summarize CEO Weekly Updates" action, a one-click chat operation in the email-agent demo (`anthropics/claude-agent-sdk-demos`), prepares its emails in TypeScript before prompting the AI. It sorts by `received_at`, most recent first, turns each email into a "## Week N (date)" block with subject and body, and joins the blocks with `---`. The prompt requests five sections: Key Strategic Initiatives, Important Decisions, Company Performance, Team Updates, and Action Items for Leadership.

```typescript
emails.sort((a, b) => new Date(b.received_at).getTime() - new Date(a.received_at).getTime());

const emailContent = emails.map((e, idx) => {
  const date = new Date(e.received_at).toLocaleDateString();
  return `## Week ${emails.length - idx} (${date})\nSubject: ${e.subject}\n\n${e.body_text}`;
}).join("\n\n---\n\n");
```